**Decision guide: is Infor Industry AI for Claude a fit, and where should a buyer start?**

*Do you work in Infor M3 in one of the roles it serves?* The Claude marketplace lists Infor Industry AI for Claude as a plugin for buyers, production planners and customer service reps in Infor M3. Its coverage follows those roles: the morning view and delayed purchase order (PO) impact analysis for buyers, at-risk manufacturing orders with fixes for planners, and rush orders for reps.

*Do you have the connector?* The plugin requires the M3 connector (M3 BE MCP), so settle that requirement first.

*Are you new to Infor Industry AI?* Begin with `m3-foundation`, the plugin component that gets new users started.

*Is it one question or one action?* That is also work for `m3-foundation`, which answers single Infor M3 questions and actions for any role. A buyer who wants to know what a status, an action message, a warning code or a credit-stop code means can get the explanation there.

*Is it the buyer's daily work?* Choose `m3-buyer`, which runs the operational buyer's work in Infor M3. Use it for the morning view of what needs attention today, ranked by the orders that depend on it. It is also the component for purchase orders in any of four conditions: late, unconfirmed, blocked or not yet sent.

For a buyer, then, the split is between a standalone lookup or action, which goes to `m3-foundation`, and the running of the day's purchasing work, which goes to `m3-buyer`.